Priya maintains a recipe-planning service that dozens of grocery chains embed in their apps. It calls Claude on Amazon Bedrock from many places in the code, and she dreads hand-editing each call to say which chain it belongs to.

Claude Code can make those edits. Its `/claude-api user-profiles` subcommand adds user profiles to her code. A user profile stands for an end customer, and its ID on a request attributes that request to the customer. The generated code puts each ID where the cloud platform expects it, which on Amazon Bedrock means the request body.

One job stays with Priya: the subcommand doesn't link accounts, projects, or organizations. For Amazon Bedrock, each AWS account that sends user profile IDs must first be linked to the organization that creates the profiles, and running the subcommand doesn't take care of that step.